**Q: I switched our secret manager's address to `https://` in the main config, but self-hosted Claude Managed Agents 0.20.0 still won't boot. We came from 0.17.0. What did I miss?**

Look for other places that still use plain HTTP. When you upgrade from 0.17.0 or earlier, 0.20.0 doesn't start with a secret manager address that begins with `http://`, and that rule covers variables such as `AWS_ENDPOINT_URL` too. An endpoint left on `http://` in such a variable is enough to block startup.

Check your identity provider settings as well. An `issuer_url` that starts with `http://` also keeps the new release from starting. For that one, follow the steps for moving an issuer to HTTPS.